At a robotics manufacturer, Wei belongs to both the firmware group and the data group, and he cannot tell whose Claude Code settings he gets. A new contractor in neither group has the opposite question. Their administrator wants a rule that covers both.

The Claude API's Get Claude Code Managed Settings Configuration endpoint, `GET /v1/organizations/claude_code/managed_settings/configuration`, supplies the inputs. When `mode` has the type `rbac_groups`, settings follow role-based access control (RBAC) Groups: each member receives the settings of the first group in `rbac_group_order` that they belong to. That list runs highest precedence first, so if the firmware group's ID comes before the data group's, Wei gets the firmware settings. The contractor, if in none of the listed groups, receives the default settings, or no settings when no default is set.

This API is in beta, for Claude Enterprise organizations only, and every call must send `anthropic-beta: ce-claude-code-managed-settings-2026-10-06`.